An IT lead at a retail chain is scheduling a Claude Code update across 200 laptops. Her developers sign in to the company's Claude apps gateway with `/login`, and she wonders whether the update changes which model they begin on.

It can. Gateway sessions start on Opus, the same as on Claude Enterprise plans, but the version depends on the client. Before Claude Code v2.1.352, developers start on Opus 4.7. From v2.1.352, the default becomes the newest Opus the gateway offers, and the `sonnet` alias points to the newest Sonnet.

Before rolling out the update, she confirms that her gateway policies and her provider account both allow the newest Opus and Sonnet that the gateway offers. If they don't, she pins other versions instead. Skipping that check means requests can fail after developers update.